**Extension repository maintainers in MCP**

Extension repository maintainers are responsible for an official Model Context Protocol (MCP) extension repository, such as `ext-auth`, and for the extensions in it. Under SEP-2133 (created 2025-01-21), the core maintainers appoint them, the repository's MAINTAINERS.md file identifies them, and day-to-day governance is delegated to them. Ultimate authority stays with the core maintainers, who can modify, deprecate or remove any official extension. SEP-2133 is a Final historical record, and the current MCP specification is authoritative.